Retrieval augmented generation (RAG) passes information from an external knowledge base into a language model's context window to guide its output. Its effectiveness depends on the quality and relevance of two things: the external knowledge base itself, and the knowledge that is actually retrieved at runtime. This dependency belongs to the technique in general, whether the model is Claude or another LLM.